Anthropic-published plugins are not listed by the Plugins API, so their `plugin_` IDs are found through a Claude Tag Bundle, which loads plugins into Claude's Slack sessions. Pick a Bundle that should run the plugin and read its plugins with the Claude Tag API (beta, Claude Enterprise only). Next, add the plugin to that Bundle in claude.ai. A second read reveals the new ID, and you can use the same ID with other Bundles.